`add-environment` is a skill in the Eksplane plugin on the Claude marketplace. It adds an Eksplane environment to an existing cluster, and the environment can be dev, staging, demo, test, sandbox, prod or `<name>-recovery`. The skill copies the environment's configuration and fills it in, gives the environment its own state keys, and then checks and previews it.